**Q: New to the Claude Console. Do I need a separate API key for each workspace my script touches?**

Not if you use a personal key or a service account key, which act as you or as a service account. You can scope either kind to a single workspace or to the organization.

A key scoped to the organization works in any workspace where its account is a member and can use the API, and it also works on admin endpoints. It still carries only that account's permissions. For a script that spans several workspaces, scope the key to the organization and confirm that the account belongs to each one and can use the API there.